**`doc`, `input_schema` and `tool_options` in `Anthropic::BaseTool`**

`Anthropic::BaseTool` is the class you subclass to define a tool in the Anthropic Ruby SDK. Inside it, `doc` declares the tool's `description` and `input_schema` declares its `input_schema`, while the `name` is derived from the class name. Every other property of the tool definition is declared with `tool_options`. Examples are `strict`, `cache_control`, `defer_loading`, `allowed_callers`, `eager_input_streaming` and `input_examples`.

```ruby
class Calculator < Anthropic::BaseTool
  doc "i am a calculator and i am good at math"
  input_schema CalculatorInput
  tool_options strict: true, cache_control: {type: :ephemeral}

  def call(expr)
    expr.lhs.public_send(expr.operator, expr.rhs)
  end
end
```